A museum's web developer, Adaeze, has to show her manager whether a caption-writing plugin adds anything over plain Claude Code. Her current method is to disable the plugin, rerun her prompts, and compare notes in a spreadsheet.

`claude plugin eval` runs a plugin's test cases and can score them against a no-plugin baseline, meaning the same cases run without the plugin. The `--ablation <mode>` option controls this and takes two values, `none` or `with-without`. When the option is omitted, the mode is decided per case.

To ask explicitly for the comparison, Adaeze runs this from the plugin's folder:

```bash
claude plugin eval --ablation with-without
```

She needs Claude Code v2.1.269 or later for the command.